An engineer writing a comparison guide of LLM API features reaches the row on showing a tool call's arguments while they are being produced. Her demo has Claude fill a long gardening-calendar parameter, and the first words now land much sooner. The guide's table has a HIPAA column, and she is unsure what to enter for Claude.

On Claude Platform the capability is called fine-grained tool streaming, and it is eligible for HIPAA readiness. The entry is Eligible, and the endpoint it applies to is `/v1/messages`. The feature runs on every model. A request opts in per tool by setting `eager_input_streaming` to `true` on a user-defined tool, with streaming enabled.

Her neighboring zero data retention column also reads Eligible, though restrictions apply there to Covered Models. A caveat for the guide's notes: the API does not buffer or validate the input first, so clients may receive partial or invalid JSON.